Sending a single JSON output schema does not rule out a schema compilation error on Claude Opus 5.6 or Claude Sonnet 5.6. On Amazon Bedrock and Vertex AI, and with HIPAA readiness or a customer-managed encryption key, exhausting the organization's share of compilation time is more likely even with one schema, so slow the request rate. The failure is a 429 with code `schema_compilation_rate_limit_exceeded`, or a 529 on Bedrock and Vertex AI.